Having seen an at-sign in front of paths in a teammate's scripts, a new hire at a wind-farm maintenance firm hesitates over a simple job: getting an inspection report from the laptop onto Claude Platform as an uploaded file.

The `ant` CLI's upload command needs no marker. Its `--file` flag, like other `ant` flags that take a file path, accepts the bare path:

```bash
ant files upload --file ./report.pdf
```

The teammate's scripts were doing something else. A quoted path with an `@` prefix is a file reference, which tells `ant` to read the file and inline its contents into a field of the request body. It appears inside a stdin document or a structured flag value, for example `system: "@./prompts/researcher.txt"`. To pick between the forms, check the destination: a flag that asks for a path gets the bare path, and a body field that should hold the file's contents gets the quoted `@` form.